Claude Models on Google Cloud comes in two offerings, Anthropic managed and Google managed, and both list Claude Fable 5.2 as `claude-fable-5-2` and Claude Mythos 5.2 as `claude-mythos-5-2`. Claude in Microsoft Foundry uses those same two IDs and runs both models on Anthropic infrastructure. On all of these platforms, Claude Mythos 5.2 remains limited to organizations verified through Anthropic's verification programs.